Two engineers at a ski-resort operator disagree about how the snow-report writer should hand its SPIRE token to the Claude API. One wants a sidecar, and the other wants no extra process.

The Anthropic SDK supports both under Workload Identity Federation, where a JWT-SVID (SPIRE's signed identity token) is exchanged for an access token.

- **File.** The spiffe-helper sidecar keeps the JWT-SVID current in a file, and the SDK reads it. This route needs the least code and works in every SDK language.
- **Token provider.** The application passes the SDK a provider that fetches the JWT-SVID from the SPIFFE Workload API, so spiffe-helper isn't needed. It requires a Workload API client library in the application's language; Python and Go have mature ones.

Language can settle the debate. The Java SDK doesn't accept a token provider, so a Java service must use the file.